**`platform.claude.com` in Claude Code**

`platform.claude.com` handles Anthropic Console account authentication for Claude Code. Its role reaches beyond Console accounts: for claude.ai accounts, OAuth token exchange, token refresh, and token revocation go to this host too. Both sign-in types therefore require it, and it belongs on the proxy and firewall allowlist whether developers use a Console account or a claude.ai account.